# How to Narrow Down Odd Behavior in a Claude Code Session

These steps use controls that Claude Code added in versions 2.1.169 (June 8, 2026) and 2.1.174 (June 12, 2026). Each control affects a different part of the setup.

**Step 1: Rule out your customizations.** Start Claude Code in safe mode:

```bash
claude --safe-mode
```

Version 2.1.169 introduced this troubleshooting flag together with the `CLAUDE_CODE_SAFE_MODE` environment variable. Both start Claude Code with all customizations disabled, which covers CLAUDE.md, plugins, skills, hooks and MCP servers. If the problem disappears in safe mode, those customizations are the place to look.

**Step 2: Hide what is bundled.** The items that ship with Claude Code have a control of their own. Version 2.1.169 added the `disableBundledSkills` setting and the `CLAUDE_CODE_DISABLE_BUNDLED_SKILLS` environment variable. Either one hides bundled skills, workflows and built-in slash commands from the model.

**Step 3: Correct the working directory.** A session that is in the wrong folder can be moved with the `/cd` command, another addition in 2.1.169. It takes the session to a new working directory without breaking the prompt cache mid-session.

**Step 4: Adjust scrolling in fullscreen mode.** When the complaint is about the mouse wheel, the relevant control is `wheelScrollAccelerationEnabled`. Version 2.1.174 added this setting so that a user could disable mouse-wheel scroll acceleration in fullscreen mode.

Steps 1 to 3 depend on version 2.1.169 and step 4 on version 2.1.174, so run `claude --version` first if a flag, command or setting seems to be missing.